**Q: I capped a linked app in the Claude Console, yet its total landed slightly over the cap, and the number doesn't match my invoice. Is this a bug?**

Both are expected. A spend limit in linked billing (beta), where Anthropic bills your organization for a third-party app's Claude usage, isn't exact. The request that crosses the limit is still served, and calls already running are allowed to finish, so the total can end up a little above the limit.

As for the mismatch, usage toward the limit is counted at list price and includes tokens and web searches. That counted amount can differ from the amount on your invoice.